**I assume the recurring jobs for Anthropic's on-call Claude are defined in some scheduler config file. Is that how it works?**

No. In the setup that Anthropic CI (Continuous Integration) engineer Sachin Malhotra described on August 18, 2026, routines, meaning the regular actions Claude takes, are scheduled in the on-call Slack channel with natural language prompts. His example is "run CI handoff every Monday at 9:00am EST."

Scheduling happens in the same channel where Claude Tag, which Malhotra calls the backbone of the on-call agent, does its other work. Claude Tag holds memory across the on-call Slack channel and provides the interface for giving per-turn instructions during an incident. Claude also reacts in real time to events in that channel and in others.